# Questions and answers: whose traffic is it in Claude Desktop on 3P?

**Does a web fetch come from the app or from the agent?**
It depends on the tab. Web Fetch in the Claude tab is traffic from the app, the Claude Desktop window. In Code sessions the agent, which is the Claude Code engine, makes its own web fetches.

**What about MCP servers and plugins?**
The app connects to remote managed MCP servers and syncs the plugin marketplaces you configure, alongside sign-in and the connection test. The agent sends inference requests and makes separate remote MCP connections, for instance to a server bundled with a marketplace or user-added plugin. Plugin installs in Code sessions are also the agent's.

**When does the agent run with no proxy variables?**
With no proxy configuration, the app asks the OS at session start which proxy applies to the inference endpoint. A direct answer leaves the agent without proxy variables and connecting directly, unless the OS has named an `http://` or `https://` proxy for that endpoint since Claude Desktop started.

**Can a local Code session bypass a proxy that the PAC (proxy auto-configuration) script names?**
Yes, when three things hold together: the script answers with one proxy and `DIRECT` for both the inference endpoint and an ordinary website, the proxy accepts no connection, and the endpoint accepts a direct one. Every host is then reached directly, even proxy-only ones. Leaving `DIRECT` out of the endpoint's answer prevents it.

**Why does an NTLM or Kerberos proxy refuse the built-in GitHub connector?**
Its server receives the proxy address but no credential. Run a local forwarding proxy such as Cntlm or Px that authenticates upstream, and point the OS settings or `egressProxyUrl` at it.